`call_next(request)` in an Anthropic Python SDK middleware forwards the request to the next handler, meaning the following middleware or, at the end of the chain, the step that sends it with the HTTP client. The middleware then returns that call's response or a replacement for it. Lines above the call run on the way out, and lines below it run on the way back. Middleware in the other SDK languages follows the same pattern with its own spelling of the call.

```python
print(f"-> {request.method} {request.url}")  # on the way out
response = call_next(request)
print(f"<- {response.status_code}")  # on the way back
return response
```